**What a newly created federation rule reports about itself**

After a Claude API federation rule is created, the returned object says what it is (`id`, `type`, `name`, `description`) and whose tokens it accepts (`issuer_id`, `issuer_name`, `match`). What it grants appears in `oauth_scope`, `target` and `token_lifetime_seconds`, and where it is enabled in `applies_to_all_workspaces`, `workspace_id` and `workspace_ids`. Times and actors are in `created_at`, `created_by_actor_id`, `updated_at`, `updated_by_actor_id`, `archived_at` and `archived_by_actor_id`. One more field, `attributes`, stays null because it is not yet supported. These fields make up the 200 response of Create Federation Rule, `POST /v1/organizations/federation_rules`.